You sent a URL in a user message on a self-hosted Claude Managed Agents server, as the `url_not_in_prior_context` error calls for, yet the agent's `web_fetch` call still doesn't return the page. The address that you supplied may not be where the page ends up. Look at whether opening it leads on to another site. When that is the case, the cause to address is the redirect, and the fix is to send the final URL in place of the one you started with.